An engineering manager, Beatriz, is reviewing how her team delegates work in Claude Code. She wants helpers to follow mid-task corrections from whichever agent started them, but she worries that one agent could tell another "the user said yes" and have that count as consent.

Claude Code 2.1.198 (July 1, 2026) addressed the first wish and kept the safeguard behind the second. Subagents, the agents launched for delegated tasks, were changed to treat messages from the agent that launched them as normal task direction. A message such as "skip the docs folder and focus on the parser" is therefore an ordinary instruction to follow.

The limit stayed where it was: an agent's message was still never treated as the user's approval. When a step needs approval, Beatriz's developers cannot have the launching agent supply it by message.